**What will Claude tell me if one of the parameters I asked design-space-explore to vary turns out to do nothing?**

The design-space-explore skill in Anthropic's Claude for Manufacturing plugin instructs Claude to stop before generating anything for that parameter and to say precisely which one it is and why. Its sample message explains that `hole_spacing` is set on the sketch positioning the mounting holes, but the sketch also carries a fixed 22mm dimension not tied to it, so changing `hole_spacing` won't move the holes. The message then names `wall_thickness` and `rib_count` as parameters that do drive geometry, and closes with a choice: "Do you want to fix the sketch constraint first, or proceed on the two that work?"